**I put our burn rate in CLAUDE.md, yet my Claude Agent SDK agent went and read a CSV instead. Isn't CLAUDE.md supposed to be binding? Looks like a bug.**

This is expected behavior. The Claude Cookbook tutorial "The chief of staff agent" (September 12, 2025), which runs on Opus 5.5 (`claude-opus-5-5`), explains that CLAUDE.md provides context and guidance, not hard constraints on data sources. It is loaded as background context. When detailed data files such as CSVs are also available, the agent may read those more granular files to answer precisely.

The tutorial considers this desirable in production systems, where agents should find the best data source. When you want the high-level CLAUDE.md figures instead, say so explicitly in the prompt.